**`sshConfigs` does not enable SSH remote sessions**

`sshConfigs` adds named SSH connections to the Claude Desktop environment picker, but setting it does not switch SSH remote sessions on. Which hosts Claude Desktop will connect to is governed by a separate key, `sshHostAllowlist`. If the resolved hostname of a pre-configured connection fits none of the allowlist's entries, the connection stays visible in the picker, and Claude Desktop declines to connect to it.